**Annotated listing: four session launches from one agent**

Each call below uses the Python SDK to start a Claude Managed Agents session from the same stored agent. Only the `agent` argument varies.

```python
create = client.beta.sessions.create

a = create(agent=agent.id, environment_id=environment_id)

b = create(
    agent={"type": "agent", "id": agent.id, "version": agent.version},
    environment_id=environment_id,
)

c = create(
    agent={"type": "agent_with_overrides", "id": agent.id,
           "model": "claude-opus-5-6", "system": None},
    environment_id=environment_id,
)

d = create(
    agent={"type": "agent_with_overrides", "id": agent.id,
           "version": agent.version,
           "model": {"id": "claude-opus-5-6", "inference_geo": geo}},
    environment_id=environment_id,
)
```

**Session `a`** passes the string shorthand and receives the agent's latest version.

**Session `b`** is pinned: `version` is an integer, and the session runs that exact configuration. Removing the `version` key would make `b` equivalent to `a`.

**Session `c`** uses `agent_with_overrides`, the form that alters configuration for a single session. It runs on `claude-opus-5-6`, and `None` is sent as the `null` that clears the system prompt. Having no `version`, it builds on the latest version, since that default is shared by all three forms.

**Session `d`** combines a pin with an override, so its changes apply on top of a chosen agent version. The `inference_geo` in its `model` object takes effect for the session, and the API validates `geo` against the workspace's `allowed_inference_geos` when the session is created. The `model` object is replaced in full, so `d` runs at the default effort level of `claude-opus-5-6` unless `effort` is added beside `inference_geo`.